An operations trainer has run three sessions on a new AI agent, complete with diagrams of how it works. A month later, most of the analysts still do the job the old way.

Anthropic's forward deployed engineering (FDE) agent playbook anticipates this outcome. It holds that training is not enough on its own and that teams should plan for change management too, because explaining how an agent works often does not change how people work.

The playbook's advice is to address each group of users and explain why they should use the agent. That explanation covers three points: what gets easier for them, what changes in their day, and what stays with them. The trainer's next step is to answer those three questions for the analysts, and then answer them again for each other group that uses the agent.